**Can the rubric in a Claude Managed Agents outcome dictate how the deliverable is organized, like file type and sheet names?**

Yes. A rubric, the markdown criteria that a grader applies to the agent's artifact, can describe the structure of the result as well as its content. The Output Quality section of an example rubric for a discounted cash flow (DCF) model shows how:

```markdown
## Output Quality
- All figures are in a single .xlsx file with clearly labeled sheets
- Key assumptions are on a separate "Assumptions" sheet
- Sensitivity analysis on WACC and terminal growth rate is included
```

These lines fix the file format, name a specific sheet, and require a particular analysis. The grader scores each of them independently. Outcomes are in beta.